**Where exactly does `accumulate()` go?**

*Someone told me the Anthropic Rust SDK can assemble the whole Claude message from a stream. Do I call it on the stream after awaiting?*

Before awaiting. Chain it onto `create_stream()`, then `.await`. After that, `final_message()` returns the finished message, including fields such as `message.usage.output_tokens`:

```rust
let mut stream = client.messages().create_stream(params).accumulate().await?;
while let Some(event) = stream.try_next().await? {
    if let Some(text) = event.text_delta() {
        print!("{text}");
    }
}
let message = stream.final_message().await?;
println!("\n{} output tokens", message.usage.output_tokens);
```

The `while` loop is optional. If you don't need the events themselves, delete it and call `stream.final_message().await?` straight away. This applies to the Rust SDK, which is in beta.